**Putting a verified Azure key to work for one Claude Platform workspace**

To protect a workspace with your customer-managed encryption key (CMEK), keeping in mind that this can't be undone:

1. On the Claude Console's Data retention page, select the workspace from the top dropdown.
2. Select the key under **Encryption key** and click **Save**.
3. Check the box saying you have read the CMEK documentation and click **Confirm**.

Your cloud provider's audit log records Anthropic's calls to the key once it takes effect. The on-screen confirmation reads **Workspace settings updated.**